**Q: Can my program ask what a Claude model supports, or do I have to hardcode it?**

Your program can ask. The Models API, which is part of the Claude API, lets you query a Claude model's limits and capabilities from code. Its reference is here:

```text
https://platform.claude.com/docs/en/api/models/list
```

Suppose you are building an internal tool that lets engineers switch among Claude Opus 5.6 (`claude-opus-5-6`), Claude Sonnet 5.6, and Claude Haiku 5.5. Rather than typing each model's limits into a constants file by hand, the tool can look up the selected model's limits and capabilities through the Models API and work from the answer. Check the reference for the exact request and response format before writing the integration.